An engineering manager at a software vendor keeps hitting the same wall: what her team builds for one bank is useless for the next. She wonders whether others in financial software have faced this.

Parcha, a company that provides AI customer due diligence to banks and fintechs, did. Anthropic's case study on Parcha calls it a paradox: all financial institutions need to monitor transactions and conduct customer due diligence, but each does it differently. Traditional approaches led engineering teams to build rigid workflows for specific customers, and these were nearly impossible to adapt for others.

Owning the tooling had not removed the problem. Parcha had spent two years developing its own workflow engine and still needed to make it work more naturally and flexibly across its entire customer base. Parcha's answer was to add the Claude Agent SDK to its platform so that the product could adapt dynamically.